An onboarding wizard for a subtitle-translation tool fires a sample request the instant a film school finishes approving payment for its own Claude usage. Occasionally the sample is refused, although the link looks healthy.

In linked billing (Claude Platform OAuth, beta, Claude API), a connection status of `connected` alongside `403` `user_profile_billing_not_authorized` has two known explanations.

The first is a brand-new connection between the customer's Claude organization and your user profile. It usually works at once but can take about 10 seconds after the code exchange. The wizard should wait until about 10 seconds have passed since the exchange, then send the request once more.

The second is an access token left over from an earlier connection, which should be replaced with the new connection's token.

When neither fits, send a refused request's ID to Anthropic support, or to your Anthropic account team if you have one.